**Q: Confused here. The binary in my OpenShell sandbox already talks to this host with its credential. I only added one more HTTP method, and the proposal still went to review. Why?**

Adding a method is a finding of its own. The OpenShell prover, the gateway's check on proposed policy changes, raises `capability_expansion` when a proposal adds a new HTTP method on a (binary, host, port) that already had credentialed reach. NVIDIA OpenShell's policy advisor guide (v0.1.2) names mutating methods (PUT, POST, PATCH, DELETE) as typical sources of it. The reviewer sees exactly which method was added and decides whether it is part of the agent's task. Since any finding blocks auto-approval, the proposal waits in `pending` until that decision.